**Code review: a Managed Agents spawn script that passes too much**

This Bash script was submitted for a self-hosted Claude Managed Agents (beta) environment. The poller, `ant beta:worker poll --on-work ./spawn.sh`, calls it to launch a sandbox for each claimed work item.

```bash
#!/bin/bash
exec docker run --rm \
  -e ANTHROPIC_SESSION_ID -e ANTHROPIC_WORK_ID \
  -e ANTHROPIC_ENVIRONMENT_ID -e ANTHROPIC_ENVIRONMENT_KEY \
  -e ANTHROPIC_WORK_SECRET \
  your-image
```

**Remove the environment key.** The poller does set `ANTHROPIC_ENVIRONMENT_KEY` for the script, alongside `ANTHROPIC_WORK_ID`, `ANTHROPIC_ENVIRONMENT_ID`, and `ANTHROPIC_SESSION_ID`. The key belongs on the host, however. It opens every session in the environment, and the agent's commands can read the worker's variables.

**Read the secret.** `ANTHROPIC_WORK_SECRET` is forwarded here but never assigned. The worker authenticates with this per-session secret, which arrives in the work item's JSON on standard input. Parse it with `jq`, and install `jq` on the poller host.

**Forward `ANTHROPIC_BASE_URL`.** It completes the set of five variables to pass. The script sees a value only when one is set on the poller's host.

**Mount `/workspace`.** A per-session host directory lets you collect deliverables after the sandbox exits. It also captures the downloaded `skills/` tree and intermediate files.

The corrected version:

```bash
#!/bin/bash
ANTHROPIC_WORK_SECRET="$(jq -r '.secret // empty')"
export ANTHROPIC_WORK_SECRET
mkdir -p "/host/outputs/$ANTHROPIC_SESSION_ID"
exec docker run --rm \
  -e ANTHROPIC_SESSION_ID -e ANTHROPIC_WORK_ID \
  -e ANTHROPIC_ENVIRONMENT_ID -e ANTHROPIC_BASE_URL \
  -e ANTHROPIC_WORK_SECRET \
  -v "/host/outputs/$ANTHROPIC_SESSION_ID":/workspace \
  your-image
```

If a different launcher later replaces `docker run`, it should receive these five variables and not the script's full environment.